**Q: Can I stop members from starting Claude Code on the web sessions in their own personal cloud environments? We'd like everyone on the ones we set up for the org.**

Yes, on Team and Enterprise plans. The Claude Code 2.1.347 release (December 14, 2026) added an Owner setting for Claude Code on the web that turns off personal cloud environments. With personal environments off, members can start new sessions only in environments that are shared with the organization.

It's an Owner setting, so someone with that role has to change it. Since shared environments become the only place to start a new session, make sure the ones your members need are shared with the organization before the setting is switched.